The global variable conflict is what the Zoom plugin's `zoom-apps-sdk` skill calls the #1 gotcha in Zoom Apps development. The CDN script for the Zoom Apps SDK defines `window.zoomSdk` globally. An app that then writes `let zoomSdk = ...` declares the same name again, which causes a redeclaration SyntaxError in Zoom's browser. The skill gives two fixes: use the NPM import, or pick a different variable name:

```javascript
let sdk = window.zoomSdk
```